Agents at a real estate brokerage use Claude in browsers, on laptops and on phones between viewings. Their developer assumes that screening listing documents will take one integration per app.

One setup reaches all of them. File checks, an Inference hooks feature in beta for Claude Enterprise, send a covered upload's details to the organization's AI security server for an `allow` or `deny`. They cover files that a member attaches in a chat on claude.ai, including a chat in the unified Claude experience, or in a project. The coverage includes Claude Desktop and the mobile apps.

Two gaps matter here. A plain text or code file that the app reads itself is an exception, so an agent's notes saved as plain text can bypass the file check. The new version of projects isn't checked, or isn't always checked, so the developer should find out which version the agents use.